**Why Claude can't edit a Claude Code settings file**

A restriction on where Claude writes would be easy to undo if Claude could rewrite the file that holds it. Claude Code therefore refuses Claude's writes to its own settings files whenever writes outside the working directories are blocked. The tool call fails, and the error says that writes to Claude Code settings files are blocked. Two conditions produce it together: Claude Code regards the target path as a settings file, and the setting `permissions.blockWritesOutsideWorkingDirectories` is on.